**The one Bedrock call that nests the customer's ID**

Placing an end customer's ID at the top level of the request body is right for Claude on Amazon Bedrock in general, and for `InvokeModel` in particular. One call wants it a level deeper, as in this partial body:

```json
{
  "additionalModelRequestFields": {
    "user_profile_id": "uprof_011CZkZCu8hGbp5mYRQgUmz9"
  }
}
```

The value is the ID of the customer's user profile, and the call that uses this nested form is `Converse`.